**Bounding billed follow-up requests in Python**

Each automatic continuation of a paused Claude turn is a billed request, so a Python application sets how many one turn may use. This client permits three for a `claude-opus-5-6` stream, and a turn that needs more can come back unfinished:

```python
from anthropic import Anthropic, BetaAutoResumeMiddleware

client = Anthropic(middleware=[BetaAutoResumeMiddleware(max_resumes=3)])

with client.beta.messages.stream(
    model="claude-opus-5-6",
    max_tokens=32768,
    messages=[{"role": "user", "content": "Write a 20,000-word handbook on database migrations."}],
) as stream:
    response = stream.get_final_message()

print(response.stop_details)
```

The cap comes from `max_resumes` on `BetaAutoResumeMiddleware`, the Anthropic Python SDK helper for the Resumable Messages beta.